Every model call at a home appliance chain passes through an internal gateway that the platform team maintains. A developer building a storefront assistant for washers and refrigerators needs a starting point that can send its traffic the same way.

Claude for commerce, an open-source blueprint for shopping and merchant agents on Claude, allows this in two of its three implementations. The Messages API runtime and the Claude Agent SDK runtime can each run through your own gateway. The same two runtimes also run against Amazon Bedrock, Claude Models on Google Cloud (Google managed), Microsoft Foundry, or the Claude API itself.

The developer picks one of those two runtimes and opens the repository's deployment guide to see where it selects its platform. The third implementation, on Claude Managed Agents, runs on the Claude API, so it isn't the one to choose for the gateway.